Insurance Notifications, a response category of the legal-response skill in Anthropic's Legal Productivity Plugin, has three sub-categories: initial claim notification, supplemental information and reservation of rights response. The skill lists four key elements for templates in this category. They are the policy number and coverage period, a description of the matter or incident, a timeline of events, and the requested coverage confirmation. The inquiry type used with `/legal-response` for these is `insurance`.